**Q: I'd rather write a basic hookify rule by hand. What goes in the file if I only want to match one pattern?**

A simple single-pattern rule for Anthropic's hookify plugin has five frontmatter fields, `name`, `enabled`, `event`, `pattern` and `action`, followed by the markdown message to display. This is the file `.claude/hookify.dangerous-rm.local.md` from the hookify README:

```markdown
---
name: block-dangerous-rm
enabled: true
event: bash
pattern: rm\s+-rf
action: block
---

⚠️ **Dangerous rm command detected!**

This command could delete important files. Please:
- Verify the path is correct
- Consider using a safer approach
- Make sure you have backups
```

Here `event: bash` makes the rule trigger on Bash tool commands, `pattern: rm\s+-rf` is the regex to match, and `action: block` prevents the operation from executing.